The year 1994 is where Anthropic's guide on Zero Trust for AI agents begins the history of the approach that authenticates and authorizes every access request regardless of its origin. In the guide's account, the roots of Zero Trust stretch back to a doctoral thesis from that year, written at the University of Stirling, in which the concept was first formalized. The thesis was the work of Stephen Paul Marsh.